A full-stack developer has lost afternoons to bugs where the browser sent one shape of data and the server expected another, because each side kept its own copy of the types. The Canopy build plan, in Anthropic's archived riv2025-long-horizon-coding-agent-demo repository, addresses this with one shared contract. The `shared/` package, named `@canopy/shared`, holds the Zod schemas that define the API, and the plan calls it "the foundation — write FIRST, never drift". Two rules follow. Lambda handlers import from `@canopy/shared` for validation, with no duplicate types. The frontend API client is typed against `shared/endpoints.ts`, with no freestyle types. Because both sides import their types from the same package, the plan says that contract mismatch is impossible at compile time.